**Agent Skill evaluations: role and tooling**

Evaluations of Agent Skills are test scenarios that measure how well Claude performs with a Skill, meaning a `SKILL.md` instruction package. They are the source of truth for a Skill's effectiveness. There is currently no built-in way to run these evaluations, so a test case written as JSON has no ready-made runner. Developers can create their own evaluation system to run them.